**Requiring zero failures in an MCP load test**

One failed call is enough to fail an MCP Inspector load run that permits no errors, however many calls succeeded. Rounding can't hide it, since the check ignores the rounded `errorRate` field and computes (`toolErrors` + `errors`) / `requests` exactly. Landing precisely on a threshold counts as a pass for every load threshold, so a run with no failures clears a limit of zero. The setting for this is `--load-max-error-rate 0`.